**A shorter tool list for read-only work**

The obvious way to build a read-only mode is to send fewer entries in `tools` once the mode starts. On Claude Fable 5.1, which has preserved thinking, that rewrites something the earlier reasoning was bound to, so the Claude API drops the affected reasoning (`drop_block`) or fails the request (`error`). The append-only approach avoids the in-place swap: withdraw the tools with `tool_removal`, and use `tool_addition` to offer them again. The same holds for a plan mode.